**What must be running for Claude to use your Chrome**

A journalist wants Claude to work on pages in his own Chrome browser, sometimes starting the task from Claude on the web and sometimes from his phone. He's unsure what has to be left running. Claude in Chrome, the extension that lets Claude work in his Chrome browser, has different requirements for each case.

From the web, Chrome needs to be open with the extension signed in. He doesn't need a connected computer, with two exceptions: his organization requires trusted devices, or he's on the legacy layout, where the message box shows **Chat** and **Cowork**. In either case a connected computer is needed.

From his phone, the conversation needs a connected computer, but the Claude Desktop app doesn't have to be open.